# Cross-matter context in the ip-legal plugin

Lawyers in private practice work for many clients, and the ip-legal plugin in Anthropic's claude-for-legal repository gives each matter its own folder under `matters/`. Whether a skill may look beyond the folder it is working in depends on one setting, the `Cross-matter context:` flag in the practice-level CLAUDE.md, the file that holds the practice profile.

The flag's default value is `off`. In that state, according to the matter-workspace skill, a skill working in matter A never reads files in `matters/B/` for any other B. The skill calls this "the confidentiality guarantee the setting exists to provide."

Turning the flag `on` does not open every folder by default. A skill may then read across matters only when the user explicitly asks for it, as in "show me every enforcement letter we've sent on this mark across matters". Without such a request, only the active matter is loaded.

A single matter can record a stricter position. The `matter.md` template has a heading for matter-specific overrides, meaning departures from the practice-level posture that hold for that matter alone. One of its illustrative entries reads "Clean-team: matter files not readable even with cross-matter context on." The other two examples concern a measured enforcement posture where the house default is aggressive, and an additional sign-off required before a letter is sent.

The matter-workspace skill passes no judgment on whether cross-matter access is appropriate; it reads the flag and obeys. Its role with outputs is equally narrow. It does not route them automatically. It tells a substantive skill (one that does the legal work) which matter folder is active, and that skill decides where to write and what to put there.